**Q: Reviewing our per-session sandbox design for Claude Managed Agents, I see two credentials moving around. How far does each one reach, and where is each allowed to live?**

They differ in scope. In self-hosted Managed Agents (beta, header `managed-agents-2026-04-01`), a claimed work item can carry a `secret` that Anthropic issues for one session. The environment key is much broader, since it gives access to every session in the environment.

Placement matters because the agent's commands can read the worker's environment variables. The secret should go only into the sandbox serving its own session, and it should never be written to a log. The environment key stays outside the sandbox, on the host that polls for work.